**`model_access`**

`model_access` is a setting in the Compliance API's effective organization settings response (GET `/v1/compliance/organizations/{organization_id}/settings`). It gives the organization-wide access setting for each model that is publicly available without separate approval. In every entry, `api_name` is the model, `enabled` says whether it is turned on for the organization, and `max_effort_level` is the organization-wide effort limit: `low`, `medium`, `high`, `xhigh` or `max`, or null when none is set. What a member can use also depends on other factors, such as custom roles.

```json
{
  "api_name": "api_name",
  "enabled": true,
  "max_effort_level": null
}
```